An event planner, Gabriel, wants to keep talking with Claude out loud while it works on a task for him. In the new Claude experience this works: voice mode, where he speaks and Claude answers aloud, is available in any conversation, including ones where Claude is working on a task. Then he opens Claude Cowork, looks for the same spoken back-and-forth, and cannot find it. Nothing is broken. Claude Cowork offers dictation, which converts speech to text so he can enter prompts by speaking, but it does not offer voice mode. In Cowork, Gabriel can dictate his instructions; for a conversation in which Claude talks back while a task is under way, he uses a conversation in the new Claude experience.